An event can reach a Zoom calendar by routes other than the standard insert. To quick-add an event, an app sends POST to `/calendars/{calId}/events/quickAdd`, the operation called `Quickaddevent`. To import an event, it sends POST to `/calendars/{calId}/events/import`, which is `Importevent`. In both paths `{calId}` identifies the calendar that receives the event. The Zoom plugin's inventory of the Zoom Calendar API, in anthropics/knowledge-work-plugins, places both under the events tag.